A physical education teacher has a list of class teams for the end-of-term volleyball day and wants a sheet for the gym wall showing who meets whom. Drawing all those lines by hand with a ruler takes an evening, and one mistake means starting over.

Tournament Bracket Maker is a plugin listed in the Claude marketplace on claude.com for this kind of job. Its listing describes the exchange in one sentence: "Give Claude the teams or players and get a tournament bracket to print". The teacher's part is to supply the names of the teams, or of individual players if the event is one against one. What comes back is a bracket intended for printing. The marketplace page for Tournament Bracket Maker has an "Add to Claude" link, which opens in a new tab.